# Worked example: turning "500 errors" into a finding

Suppose someone posts "500 errors" in an incident channel. The checklist of the `incident-investigate` skill, part of Anthropic's claude-tag-oncall plugin, uses this figure to show why a count must become a rate.

**Rate.** Over an hour at 50k rpm (requests per minute), the service handled 50,000 × 60 = 3,000,000 requests. Dividing 500 by that total gives 0.017%. The finding names the denominator and quotes numerator, denominator and ratio together, because a denominator can move as well: when clients give up during an outage, a ratio can fall while absolute failures rise. Each number carries its unit, since ms and s, bytes and bits, per-second and per-minute, and percent and ratio are easily confused.

**What was counted.** Many "availability" ratios count only 5xx responses. Timeouts surfaced as 499/504 at a proxy, 4xx from auth or quota failures, and requests that never arrived are invisible to them. Latency has a similar blind spot: the mean barely moves when 2% of requests take 30 s, so the investigator looks at p99, max and the count of requests over a bound such as 5 s.

**Where it was counted.** If the errors came from an inner layer and the client retries, one failed user action appears as several failed calls. That count describes load on the dependency accurately but overstates user impact, which is measured at the outermost layer. If a limiter, shedder or breaker has tripped, the denominator behind it covers only admitted traffic; the rejected/dropped counter or client-side attempts show real demand.

**How it was aggregated.** Dashboards default to avg or sum across hosts or pods, so the investigator switches to max, or groups by host, pod or shard, before calling the service fine or broken.